**List Memories (Amazon Bedrock): the endpoint**

List Memories is an endpoint of the Claude API beta on Amazon Bedrock. It answers a GET request with the memories held in one memory store, which is the container named by the ID in the path. Results arrive one page at a time, and a further request fetches each following page.

```
GET /anthropic/v1/memory_stores/{memory_store_id}/memories
```